**What fields should I expect in the JSON when I retrieve a Claude Managed Agent? I'd like to know before I write the parser, especially about nulls.**

The sample 200 response for the beta Claude API endpoint Get Agent (`GET /v1/agents/{agent_id}`) has sixteen top-level fields: `id`, `archived_at`, `created_at`, `description`, `execution_identity`, `mcp_servers`, `metadata`, `model`, `multiagent`, `name`, `skills`, `system`, `tools`, `type`, `updated_at` and `version`.

Two of them are `null` in that sample, so your parser should accept null for both, and `execution_identity` is a nested object:

```json
{
  "archived_at": null,
  "execution_identity": {
    "type": "service_account"
  },
  "multiagent": null
}
```

Those values belong to the sample agent, which is named "My First Agent" and is at version 1.